Session data in Claude Managed Agents is stored by the sandbox and by Anthropic, and there is no ZDR, meaning zero data retention. A founder who plans to give an agent anything sensitive should hear this, along with the alternative: for the first version, v0, synthesized data will do. Delivering that reminder is one of Claude's instructions in the inputs step of the founder interview in Anthropic's launch-your-agent skill.